Two friends each run a small product on the Claude API: one has a podcast transcript summarizer, and the other has a tool that drafts real estate listings. The podcast developer copies his friend's throughput and monthly cost ceilings into his own configuration file, believing that every customer gets identical numbers.

That shortcut can give him wrong values. Claude API limits are organized into usage tiers, and each tier has its own spend limits and rate limits. The spend limit is the maximum monthly cost of API usage, while the rate limits are the maximum requests per minute and tokens per minute. If the two organizations sit on different tiers, the friend's figures describe a different tier.

He should take his numbers from his own organization's Claude Console pages: `https://platform.claude.com/spending/rate-limits` and `https://platform.claude.com/spending/spend-limits`.